Accuracy on triage labels stayed nearly flat whenever Claude Sonnet 5 sessions made their cache-breaking changes, an effort switch and an added tool that force cached tokens to be rewritten. Anthropic's August 2026 test used an 80,000-token trigger for compaction, which summarizes a long conversation. The three arms run on August 24 (no changes, changes mid-session, changes just after compaction) each averaged 14.2 of 20 labels. The arm run on August 25, with the changes on the request that triggered compaction, averaged 14.7.